For an escape-room design tool, a developer is writing a test and needs to know what to expect. One history will go to three requests in a row, with only the model ID changing and new messages appended. Preserved thinking, the Claude Platform feature that decides which returned thinking blocks (Claude's earlier reasoning) are usable, gives this result:

1. **Claude Fable 5.1** reads thinking block 1 from the earlier turn and writes block 2.
2. **Claude Opus 5.5** can't read Claude Fable 5.1's blocks, so 1 and 2 go unread with no error. It writes block 3.
3. **Claude Fable 5.1** reads blocks 1, 2 and 3, then writes block 4.

The test should expect the middle request to succeed. The last request regains the first two blocks because the Claude API never changes the messages, provided the tool's code didn't remove them.